Transcripts and multi-camera (multicam) footage each get a pair of tools in a Claude marketplace plugin for cutting interviews. For transcripts, the names are `find_transcript_segments` and `correct_transcript`. For multicam material, one name refers to creating a group, `create_multicam_group`, and the other to placing media in it, `assign_media_to_multicam_group`. All four are entries in the tool list of the Eddie AI plugin.